**`ComputerLeftClickInput`**

`ComputerLeftClickInput` is an input object of the `computer` toolset in the Claude Messages API, used by the `left_click` action. It clicks the left mouse button at the specified (x, y) pixel coordinate. If `coordinate` is omitted, the click is made at the current cursor position. The object appears as the `input` of a `ComputerLeftClickToolUseBlock`:

```
ComputerLeftClickToolUseBlock
  input: ComputerLeftClickInput
  name: "left_click"
  toolset_name: "computer"
```